# Code review: edits to stop-hook-nudge.sh for a Claude Code self-hosted runner

A teammate proposed simplifying the reference `Stop` hook, the script that prompts Claude to commit and push when it finishes responding in a self-hosted environment (public beta on Team and Enterprise plans). Four of the changes should be reverted.

**Removed the git wrapper.** Restore these lines:

```sh
GIT_OPTIONAL_LOCKS=0
export GIT_OPTIONAL_LOCKS
git() { command git -c core.fsmonitor= -c core.hooksPath=/dev/null "$@"; }
```

The hook executes outside Claude Code's Bash sandbox, and a checkout's git settings can name programs for git to start. These lines switch off some of those features but not all of them, so we still cannot count on the sandbox alone.

**Shortened the status call to `git status --porcelain`.** Restore the full form, where `$d` is `$CLAUDE_PROJECT_DIR`:

```sh
s=$(git -C "$d" status --porcelain --ignore-submodules=dirty -- . ':(exclude).claude/' 2>/dev/null)
```

It catches staged, unstaged and untracked changes while leaving out `.claude/`. That directory holds operator-seeded settings and state the CLI writes at runtime, such as the scheduler lock, worktrees and routine state. None of it is work that Claude should push.

**Deleted the re-entry guard.** Claude Code sends `stop_hook_active` as `true` when it re-invokes the hook after a block, and this check is what holds the script to a single nudge per turn:

```sh
in=$(cat)
case "$in" in *'"stop_hook_active":true'*) exit 0 ;; esac
```

Your concern about spacing is fair, because the pattern assumes compact JSON with no space after the colon. Parse the payload with jq if you want whitespace tolerance.

**Added the branch name to the message.** Take it out, since a branch name is not trusted text. The script asks Claude to create and push a branch on a detached HEAD, and otherwise to push the checked-out branch without naming it.